Crunched is an AI Excel analyst built for Excel power users in management consulting, investment banking, private equity and investment firms. According to Anthropic's case study on the company, Claude Opus 4.5 let Crunched enable economically useful analyses that had previously been cost-prohibitive. These were analyses that senior dealmakers identified as valuable but that stayed too expensive given time and capacity constraints. The case study said the pattern extended across project and deal types.